Two separate conditions can turn accounts receivable (AR) red: a single invoice 60+ days past due, or a 61+ day bucket whose total exceeds 10% of AR. One invoice at 31–60 days past due is enough for yellow, and green requires that no invoice be past 31 days. These defaults make up the AR aging threshold of the business-pulse skill in Anthropic's Small Business plugin.